An operations engineer named Dario receives a new transcription service to deploy. It was copied from an official Zoom example and demands a newer JavaScript runtime than his company's servers run. He wants to know whether that demand is essential before he plans an upgrade.

The requirement came from Zoom's scribe-quickstart sample, which assumes Node `>=24`. The Zoom plugin for Claude, found in the anthropics/knowledge-work-plugins repository, flags this among the caveats in its Scribe "Samples Validation" reference. It calls the assumption "stricter than many deployment environments actually need."

Its advice is: "Verify your runtime before copying that constraint unchanged." The reference names no lower minimum version, so Dario has no substitute number to paste in. He should check the service against the Node version his environment provides, then decide whether to keep `>=24` or set a constraint that he has verified.